Collecting every project or project attachment from the Compliance API for Claude Enterprise means continuing past short pages and even empty ones, since more results can follow. The list is finished only when a response includes values like these:

```json
{
  "has_more": false,
  "next_page": null
}
```

Chats and the Activity Feed page with `first_id` and `last_id` cursors, which these two lists don't use. While `has_more` stays `true`, copy the opaque `next_page` value into the `page` query parameter of the following request.